A ski-rental shop's agent has so far only reorganised booking files. Now the owner asks for a morning note on snow conditions, gathered from public resort pages, and the agent has no way to get online.

Claude Managed Agents has two web tools, `web_fetch` and `web_search`. They should be enabled only when the job as described needs the web; general-purpose or open-ended jobs keep them off. The snow note does need the web, while the file work did not. In the PHP SDK (`beta` namespace, examples need 1.0.0+), each tool has its own entry in the `configs` array of `BetaManagedAgentsAgentToolset20260401Params::with()`:

```php
configs: [
    BetaManagedAgentsWebFetchToolConfigParams::with(enabled: true),
    BetaManagedAgentsWebSearchToolConfigParams::with(enabled: true),
],
```

For an agent that only handles the files, both entries read `enabled: false`.